**Q: What does the setup conversation look like when the claude-for-legal Law Student plugin builds a study plan?**

It is a sequence of single questions. The `study-plan` skill in Anthropic's anthropics/claude-for-legal repository tells Claude to "Ask and wait" rather than bulk every question into one prompt. The inputs are the exam date, the subjects to cover, your strongest and weakest subjects, the hours per week you can realistically sustain, your life context (job, family, commute and so on), your preferred study methods, and days off per week. There is also a checkpoint at the end: before writing the plan, the skill has Claude summarize it in prose, confirm it with you, and adjust it based on your answer.